**I set `ANTHROPIC_AUTH_TOKEN` for our gateway, but the self-hosted Managed Agents server seems to send our old API key. Why?**

Most likely `ANTHROPIC_API_KEY` is still set. When a self-hosted Claude Managed Agents server reaches a model gateway under the default `anthropic` provider and both variables exist, it sends the API key to the gateway instead of the token. Remove `ANTHROPIC_API_KEY` in the same change that introduces `ANTHROPIC_AUTH_TOKEN`.

Where to find the key depends on the install. Docker Compose keeps it in `.env`. Kubernetes keeps it in the `cma-server-upstream` Secret, although that Secret goes by another name if your server values file has `earlierNames: true`.